**Q: I want to start testing my Claude API prompts properly instead of eyeballing a few replies. Where do I begin? Do I need a scoring system first?**

Begin with the prompt itself. Building a custom prompt evaluation workflow for the Claude API starts with two steps: you write a solid prompt, and then you generate test data to see how well that prompt performs.

Claude Academy's "Building with the Claude API" course follows this order with a prompt that helps users write AWS-specific code. It states the goal, writes a first version of the prompt, and then produces an evaluation dataset, which is the set of inputs that get fed into the prompt. The dataset is saved to a file so it can be loaded later, when the evaluation runs.